**How to get started with the AI-native SDLC playbook**

"The AI-native SDLC playbook" is a Claude Academy course on bringing Claude into every stage of the software development lifecycle (SDLC), with the goal that reviews and approvals keep pace with code written by AI. Its practices are called plays. These steps lead to your first one.

1. **Check the general prerequisites.** You should be at ease using Claude Code day to day. You also need a Git repository and a CI pipeline, along with permission to change both.

2. **Learn the differences.** The course goes through six stages and identifies what changes at each one between a traditional lifecycle and an AI-native one.

3. **Pick a first play from the dependency graph.** The playbook includes this graph, and choosing a starting play from it is one of the skills the course teaches.

4. **Read that play's "Getting started" part.** Every play states its own prerequisites there. For several plays, nothing is required beforehand.

5. **Learn the planning file.** The file intent.md is short and version-controlled, and it records what is wanted, the reason for it, and the constraints. One working session with Claude turns it into a requirements and design spec.

6. **Sort your institutional knowledge.** For each piece of it, decide whether it belongs in CLAUDE.md, in a skill, or in a hook. The course covers how to make that decision.